A podcast company feeds long transcripts to Claude and asks for detailed show notes. Its developer needs two numbers: how much a model can take in, and how much it can write back. He looked up the model, saw a field named `max_tokens`, and took it for the size of the input limit.

On a model object from the Claude Models API, the two limits are separate integer fields. `max_input_tokens` is the context window, and `max_tokens` is the maximum number of output tokens. The Anthropic Python SDK exposes both as attributes, shown here for Claude Opus 4.8 with `client` as the SDK client:

```python
m = client.models.retrieve("claude-opus-4-8")
m.max_input_tokens   # context window (int)
m.max_tokens         # max output tokens (int)
```

Transcript length is judged against `max_input_tokens`. The possible length of the show notes is bounded by `max_tokens`.